**Q: If nothing has shipped, I figure an NCR from Claude for Manufacturing just lists the locations that hold parts. Correct?**

Not correct. The `ncr-writeup` skill in Anthropic's Claude for Manufacturing plugin addresses all five containment locations in every nonconformance report (NCR), including those with a zero quantity:

1. `installed_at_customer`
2. `at_customer`
3. `in_transit`
4. `wip_at_machine`
5. `finished_goods`

They are ordered by urgency, which is roughly the reverse of how easy they are to reach. None may be dropped, because an omitted location reads as "no parts there" rather than "nobody has checked." A location with nothing in it still gets its own entry.